**Get Skill (Claude API, beta)**

Get Skill is an endpoint in the beta part of the Claude API reference. It retrieves a single skill, and the request is an HTTP `GET` to this path:

```
GET /v1/skills/{skill_id}
```

The `{skill_id}` segment is replaced with the unique identifier of the skill that the caller wants. A successful call returns that one skill as a `BetaSkill` object.